**Scenario analysis: pausing a Bash hook in Claude Code and what happens to the status line**

A repository's `.claude/settings.json` runs a check script ahead of each Bash tool call, using the `PreToolUse` event, the matcher `Bash`, and a handler of type `command`:

```json
{
  "hooks": {
    "PreToolUse": [
      {
        "matcher": "Bash",
        "hooks": [
          { "type": "command", "command": "~/.claude/hooks/check-bash.sh" }
        ]
      }
    ]
  }
}
```

A developer on the project also has a custom status line (`statusLine`) and a custom `@` autocomplete command (`fileSuggestion`). Claude Code decides first whether those two are off entirely, and only then whether they are narrowed to managed settings, which are the settings an organization deploys.

**The developer pauses hooks locally.** They put `"disableAllHooks": true` in `.claude/settings.local.json`, and that value wins by settings precedence. The project hook stops. Because the key is `true` outside managed settings, `statusLine` and `fileSuggestion` are narrowed: only managed values are read.

**The administrator pauses hooks.** With `disableAllHooks` set in managed settings, every configured hook is disabled, apart from those the Agent SDK registers in process (Claude Code v2.1.242 or later). The status line and file suggestion command are off entirely, with no managed value used.

**The folder isn't trusted.** Both keys are again off entirely, under the workspace trust rule that also applies to hooks in settings files.

**The session starts with `--safe-mode`, or `allowManagedHooksOnly` is set.** Provided the first check passed, either condition narrows both keys to managed settings.